**The steps for correcting a Claude Enterprise MCP tunnel domain or ID say `mcp-tunnel` everywhere, but we installed ours under a different name. Copy them as is?**

No. Put your own install name in place of `mcp-tunnel` in each step and command, including those in related procedures that the steps link to. For an install named `tunnel-east`, a command beginning `kubectl -n mcp-tunnel` becomes `kubectl -n tunnel-east`.

The other defaults hold unless a step says otherwise. Helm commands assume `values.yaml` and the name `mcp-tunnel`. Docker Compose commands run from the install's deployment directory. If you deploy with Argo CD or `kubectl apply`, Kustomize included, follow the Helm instructions wherever your tool has no instructions of its own.